**Q: Must I read Anthropic's written prompting guide first, or can I jump straight into something with worked examples?**

You can jump in. Interactive learners can start with Anthropic's prompt engineering tutorials instead of the written guide. The one packed with examples is the GitHub repository `anthropics/prompt-eng-interactive-tutorial` (https://github.com/anthropics/prompt-eng-interactive-tutorial), which teaches prompt engineering fundamentals.

One caution applies: that tutorial was written for Claude 3 models. Where it differs from the "Prompting best practices" page in the Claude Platform documentation, follow the best practices page, which is the living reference and covers tuning for Claude's latest models. Anthropic also offers a lighter-weight version of the tutorial as an interactive Google Sheets spreadsheet.